**Worked example: an Azure team and the Pulumi plugin for Claude**

Consider a hypothetical team that defines its Azure infrastructure in Bicep templates and decides to adopt Pulumi. It adds the Pulumi plugin from the Claude plugin marketplace. The plugin's purpose is building cloud infrastructure with Pulumi, and Azure ARM is one of the four origins that its listing names for migration, alongside Terraform, CloudFormation and AWS CDK. The listing also names skills for writing infrastructure as code, troubleshooting deployments and managing secrets.

**Stage 1: conversion.** The team's first request falls under `pulumi-arm-to-pulumi`. This skill converts or migrates ARM (Azure Resource Manager) templates, Bicep templates or code to Pulumi. The team has resources already running in Azure, and importing existing Azure resources is within the skill's scope.

**Stage 2: review and refactoring.** With a Pulumi program in TypeScript to look after, an engineer wants it reviewed and asks how `Output<T>` and `apply()` should be used. Those requests match `pulumi-best-practices`, which is meant for writing, reviewing or debugging Pulumi programs in TypeScript or Python. The same skill covers the engineer's later wish to create `ComponentResource` classes and refactor resources.

**Stage 3: an audit.** Once its Pulumi organization holds many stacks, the team wants to know where one particular package is used. The `package-usage` skill tracks which stacks use that package and the version found in each. It is made for cross-stack audits of this kind and for spotting package versions that are outdated or unmaintained.